**Which Claude Desktop keys to rename before October 7, 2026**

A fallback to the fail-closed value or the default was the announced outcome for any renamed managed-configuration key still written the old way after October 7, 2026, 12:00 PM Pacific Time. To avoid it, administrators of third-party (3P) deployments were told to write `isDesktopExtensionEnabled` in place of `isDxtEnabled`, `isDesktopExtensionSignatureRequired` in place of `isDxtSignatureRequired`, and `endUserAttribution` in place of `enduserAttribution`. Likewise, `trustBootstrapDelivery` succeeded `trustBootstrapLocalExec`, and `inferenceCustomHeaders` succeeded `inferenceGatewayHeaders`. Claude Desktop v1.40609.0 announced these deprecations on 2026-08-27.